**A few customers say our welcome message never arrived. They all joined with the Claude sign-in button. Where should I look?**

Check the domain of the addresses you stored. With signing in with Claude (a Beta Service), the ID token's `email` claim is the address on the person's Claude account, and that can be an Apple relay address on `privaterelay.appleid.com` or `private.icloud.com`. Messages your app sends might not reach an address like that, which could explain the missing welcome mail. The fix is to ask the person for a contact address. A practical spot is your onboarding step: when `email` ends in either domain, show a field asking where they want to hear from you.